**`model: haiku` in a Claude Code subagent configuration**

`model: haiku` is the setting to specify in a subagent's configuration when that subagent handles simple tasks. Subagents are helpers that Claude Code delegates work to, and they run in their own context. The setting is relevant to cost because a switch to Opus in the session also applies to the subagents that inherit the session's model.

```text
model: haiku
```